**Agent tool calls with no fallback subagent in Claude Code**

A Claude Code session can lack the built-in `general-purpose` subagent, for example when `CLAUDE_AGENT_SDK_DISABLE_BUILTIN_AGENTS=1` has removed all built-in types in non-interactive mode or the Agent SDK. In such a session, an Agent tool call that leaves out `subagent_type` has nothing to fall back on. The call fails with this message:

```text
subagent_type is required
```